Nadia is the Primary Owner of a school network's Claude Team plan. She wants to know which shared artifacts teachers liked most and which ones the organization features, and she also hopes to collect each teacher's Claude profile in the same file.

The Claude organization data export covers the first part. For each shared artifact it includes the Explore status and labels, and it also records what the organization features and the hearts users gave. The hearts come without names, so Nadia can see the hearts but not which teacher gave them. Claude profiles are not in the organization export at all. Each profile is in that person's own export, which members can run if an Owner or Primary Owner has allowed it.